Breach response for an MCP tunnel on Claude Platform (research preview) applies when the tunnel token, TLS keys or proxy host may be compromised. It has six ordered steps:

1. Stop the tunnel stack.
2. Detach the upstream MCP servers.
3. Archive the tunnel.
4. Report the suspected compromise to Anthropic support.
5. Re-provision a fresh tunnel and rotate any OAuth tokens that the affected MCP servers issued.
6. Review proxy, cloudflared and MCP server logs for the suspected compromise window before bringing the new tunnel online.